**Questions and answers on "Plan First, Ship Faster: How CodeRabbit Built Agent Orchestration on Claude"**

**What is it, and where is it available?**
It is an on-demand webinar on claude.com about the agent orchestration system that CodeRabbit built on Claude.

**Who presents the system?**
David Loker, CodeRabbit's VP of AI, gives a look at how the system works and at the lessons that builders can take from its architecture. The other featured speakers come from Anthropic: Ethan Dixon (Applied AI) and Brittney Tong (Growth GTM).

**What is the webinar's argument about cost?**
It holds that rework from misaligned intent is the biggest cost of AI-assisted development. Misaligned intent is the gap between what a developer meant and what an agent built. The webinar sets this cost above the two alternatives that it names, tokens and model quality.

**Does it deny that AI coding tools made teams faster?**
No. The webinar's page states that AI coding tools helped engineering teams ship faster. Its qualification is that faster doesn't mean aligned, so speed and alignment are treated as separate matters.

**Is the content limited to CodeRabbit's own system?**
The session also addresses people who build with agents. One of its stated takeaways is a practical framework for building orchestration patterns into the viewer's own agent workflows. A builder watching it can expect both an account of CodeRabbit's architecture from Loker and a framework meant for use outside CodeRabbit.